A theater company wants its box-office agent to reach the seating tools and its costume agent to stay out. The developer's first table of permissions is keyed on the subject field of the incoming JWT, with a claim common to all agents as a fallback.

Neither key works for workload authorization grants, the JWTs that a self-hosted Claude Managed Agents deployment signs and trades for access tokens. The `sub` claim can change, and a claim that agents share doesn't tell them apart.

The OAuth authorization server identifies an agent by `iss` and `agent_id` together, and that pair must name an agent that the deployment's operator listed for it. Two permission checks follow on each request. The agent must be allowed to use the MCP server (the tool server) named in `resource`. It must also be allowed what the `scope` parameter requests, or the server's default when `scope` is absent.